A platform engineer built a chat alert that fires whenever someone alters how the organization's Claude API reaches the web. Last week an administrator changed the setting for fetching pages, and the alert stayed silent. It was watching only `web_search_api_settings`. The Compliance API records the web fetch API setting under its own update type, `web_fetch_api_settings`. Both types appear in the `updates` array of a `ClaudeOrganizationSettingsUpdated` activity, returned by `GET /v1/compliance/activities`. The alert therefore needs to match either `type` string, one for web search and one for web fetch. For `web_fetch_api_settings`, the `previous_value` (before the change) and `current_value` (after it) are objects and not plain booleans. Each is optional and may be null, so the alert's message template must cope with an absent value.